A junior associate at a small law firm has to write a research memo, and the partner reviewing it wants to click through to the authority behind each point. She works in Claude and wonders whether a research report can arrive with its sources already linked in the text.

CoCounsel Legal, a plugin in the Claude marketplace on claude.com, is aimed at this need. A plugin is an add-on for Claude, and this one's marketplace listing says that it "delivers comprehensive Westlaw Deep Research reports with inline, linked citations to Westlaw and Practical Law sources." Inline means that the citations sit within the body of the report, and linked means that they point to the Westlaw or Practical Law material being cited.

To get the plugin, she goes to https://claude.com/marketplace/plugins/cocounsel-legal and selects "Add to Claude," a link that opens in a new tab.